Oliver's agents write long engineering reports, so he raised the output limit in his Python code to a much larger number. His plain request now gets refused before any answer arrives.

This is the behavior that the Claude Cookbook notebook "Multi-agent teams under latency pressure and budgets" plans around. Its agent loop calls the Messages API without streaming and sets `max_tokens=16000`, because the SDK rejects large non-streaming requests:

```python
resp = await client.messages.create(
    model=MODEL,
    max_tokens=16000,
    system=system,
    tools=tools,
    messages=messages,
)
```

Oliver has two choices. He can keep the notebook's limit of 16000 on non-streaming calls, or he can stream the response when he needs more output. If an agent in the notebook, which defaults to `claude-fable-5-1`, does run into the limit, its final text is marked as truncated so that the cut-off is visible.